Kenji wants Claude Code to auto-approve anything that merely looks at things and leaves the project alone. His plan is one line: if the call claims to change nothing, allow it.

In a Claude Code mod's `tool.check` hook, the handler for the event that decides whether a tool call may run, the relevant field is `e.isReadOnly`. It is `true` when the tool reports the call as read-only and is otherwise absent, not `false`. It requires Claude Code v2.1.304 or later.

The one-line plan is unsafe, though. The value is the tool's own report, so a hook shouldn't approve a call on this field alone. WebFetch and Agent calls both report as read-only, yet WebFetch requests a URL and Agent starts a subagent that runs tools of its own. Kenji should also check which tool is being called before he returns `{ decision: 'allow' }`.